The Conda environment is the installation route that the scvi-tools environment reference in Anthropic's Bio-Research plugin marks as recommended. It creates a Python 3.10 environment named `scvi-env`, installs scvi-tools with pip, and adds scanpy and leidenalg as common dependencies. A PyTorch build from the `cu118` index provides GPU acceleration, which the reference recommends for large datasets.

```bash
conda create -n scvi-env python=3.10
conda activate scvi-env

pip install scvi-tools

# For GPU acceleration (recommended for large datasets)
pip install torch --index-url https://download.pytorch.org/whl/cu118

# Common dependencies
pip install scanpy leidenalg
```